**Everything is allowed, yet the install still fails**

Tom opened Claude Code plugin installs for his developers by choosing the widest option. One developer still cannot install from a public marketplace, and another cannot add a marketplace from a folder on her laptop.

In Claude for Government, the **Any source** choice of **Plugin sources** (Claude Code category of the **Config** page) is narrowed by two switches under Integrations. While **Let members add plugin marketplaces** is off, members install only from marketplaces that the **Approved plugin sources** list allows. While **Let members add their own plugins** is off, members cannot add their own marketplace from a file or folder on their machine. Tom either turns on the relevant switch or, for the first developer, adds the marketplace to the approved list. The Claude Code category appears during early access once the agency has access.